**Decision guide: which ways of running Claude Code are eligible under Anthropic's BAA**

Whether Anthropic's Business Associate Agreement (BAA) covers Claude Code depends on how a member signs in and where the session runs. Two settings matter. The *HIPAA configuration* is applied by the organization's Primary Owner to Claude Code (local mode) and Cowork (local mode), as a separate step from enabling HIPAA. *Zero data retention (ZDR)* is available for qualified accounts only.

1. **Is it the terminal with Claude Enterprise sign-in, or the Code tab of Claude Desktop?** Either route makes it eligible: the HIPAA configuration applied, or ZDR enabled.
2. **Does Claude Code use a Claude Console API key?** ZDR is the only route to eligibility.
3. **Is it a cloud session or the mobile app?** Claude Code cloud sessions, including those started from Claude Code on the web or Claude Desktop, are not covered. Claude Code in the Claude mobile app is not covered either.
4. **Is it one of these betas?** Claude Code Review, Claude Code Security, Claude Code Computer Use and Claude Code Remote Control are all outside the BAA.
5. **Is it an editor extension or an indirect connection?** The VS Code and JetBrains extensions are available but not covered. The same status applies to Claude Code through an LLM gateway or a custom base URL, and through Amazon Bedrock, Google Cloud's Agent Platform or Microsoft Foundry.

Claude Desktop appears in two answers. Its Code tab can be eligible, while a cloud session launched from the same app is not covered.